**Our self-hosted server uses single sign-on, so I have no API key. How do I register a `wag` credential over raw HTTP?**

Swap the `x-api-key` header for `Authorization: Bearer <token>` and leave the rest unchanged. A `wag` credential is the vault credential for workload authorization grants (beta) in self-hosted Claude Managed Agents, and you create it with a POST to the vault's credentials path:

```bash
curl -sS --fail-with-body "$ANTHROPIC_BASE_URL/v1/vaults/vlt_011CZkZDLs7fYzm3hXhGLUvx/credentials" \
  -H "Authorization: Bearer <token>" \
  -H "anthropic-version: 2026-10-21" \
  -H "anthropic-beta: managed-agents-2026-04-01,self-hosted-2026-12-01" \
  -H "content-type: application/json" \
  -d '{
    "display_name": "Tickets",
    "auth": {
      "type": "wag",
      "mcp_server_url": "https://mcp.example.com/tickets",
      "scope": "tickets:read"
    }
  }'
```

Without single sign-on, send `x-api-key: $ANTHROPIC_API_KEY` instead. Of all the steps that give an agent access, this is the only request that needs the `self-hosted-2026-12-01` beta.